**`--force` vs `--prune` on `ant apply`. When do I want which?**

They address different mismatches between your files and the Claude API resources tracked in `claude-lock.json`.

Use `--force` when a resource was changed, archived or deleted outside the files, for instance in the Claude Console. Without it the command exits with `refusing to apply`. With it, the edit is overwritten or a replacement is created. Check first that nobody made other changes, because the flag overwrites those too.

Use `--prune` when a resource is still in the lockfile but no file declares it anymore, such as after deleting or renaming a file. It removes the resource by archiving it, or by deleting it in the case of a skill.

```bash
ant apply --force   # override outside changes
ant apply --prune   # remove undeclared resources
```